While pricing a supplier-research feature for a procurement app, a developer copies Anthropic's $1.11 per task for Claude Sonnet 5.5 at `high` effort into the forecast as the full cost. Her agent, however, calls a search vendor that bills separately.

The figure comes from Anthropic's Messages API runs on a 50-task subset of DeepResearch Bench II, a rubric-graded research benchmark. Each cost per task covers only the model's own tokens at list prices, taken from the attempts' usage records. The $1.11 spans all 50 tasks and every attempt, averaged over three runs. The evaluation harness hosted the search and fetch tools, and those tools added no charges.

Search volume was 12 to 33 searches per task, refused attempts counted. The developer should treat Anthropic's number as a token-cost reference, count her own agent's searches, and add her vendor's fees as a separate line.